**Two ways to get a `/deploy` command in the Claude Agent SDK**

A `/deploy` command in a Claude Agent SDK session can come from either of two files, with the same behavior. One is a skill, the recommended form, at `.claude/skills/deploy/SKILL.md`. The other is a single Markdown file at `.claude/commands/deploy.md`, whose filename supplies the command name. If your project already has files of that second, older kind, called custom command files, they continue to work.